**Checklist: first pass through a self-hosted Managed Agents settings file**

Before sessions run on a self-hosted Claude Managed Agents server, work through these items in its YAML settings file. The first three are fields of an entry in `models.settings`, the map that changes or extends the server's model catalog.

- **Speed and geography.** Declare with `fast_supported` whether the model takes `speed: "fast"`, and with `inference_geo_supported` whether it takes `inference_geo`. Any model that you add needs `fast_supported`, unless its ID is a known model's ID, a hyphen and more text.
- **Forced tool calls.** To run a `web_search` or `web_fetch` call, and for nothing else, the server may send a request that compels the model to call one tool. `forced_tool_choice_supported` says whether the model accepts that, and `false` stops the server from ever forcing a tool on it.
- **System events.** Test your inference provider with a `system` role message on the model before setting `system_message_supported` to `true`. A refusal breaks all later turns of sessions that received a `system.message` event, and those turns keep failing after the field goes back to `false`.
- **Token prices.** Session budgets rely on `pricing.models`, a file-only map of `input` and `output` prices in US dollars per million tokens. Models absent from your map use Anthropic's list prices as of the server's release.
- **Runtime price.** Change `pricing.session_runtime_per_hour` (`CMA_PRICING__SESSION_RUNTIME_PER_HOUR`) from `"0"` to count dollars per session hour.
- **Console.** Leave `console.serve` (`CMA_CONSOLE__SERVE`) at its default of `true` to serve the console on your server, or set `false` to stop serving it.